**Got a `503` adding a domain entry to a Claude Tag Bundle, but the feed has an event for it. So it saved?**

Not necessarily. When a request to change the credentials or domain entries of a Claude Tag Bundle returns `503`, the Activity Feed can record events even if nothing was stored. The event alone doesn't prove that your domain entry exists.

Read the Bundle itself to find out:

* For a domain entry, read the Bundle's domain entries.
* For a credential, read the Bundle's credential list.

What those reads return is what was stored. This concerns the Claude Tag API, which is in beta and limited to Claude Enterprise organizations.